A product lead at a newsroom software company sketches a Claude Code plugin in which several editors work on one draft together and the backend announces changes as they happen. She asks her engineers whether any of the available connection styles was meant for that.

The plugin-dev toolkit's reference on MCP (Model Context Protocol) server types, in anthropics/claude-plugins-official, lists five use cases for WebSocket servers: real-time data streaming, live updates and notifications, collaborative editing, low-latency tool calls, and push notifications from the server. Her plan touches at least three of them. The WebSocket type keeps a persistent bidirectional channel open, whereas the HTTP type works by request and response. Her engineers configure the server with `"type": "ws"` and a `wss://` URL.